`JsonMissing.of()`, from `com.anthropic.core.JsonMissing` in the Anthropic Java SDK, forcibly omits a required body parameter or property when passed to its builder method. Without it, `build()` normally throws an `IllegalStateException` for an unset required value. This illustration leaves out `messages`, so `create()` receives an error from the Claude API. The technique works for only some required parameters.

```java
import com.anthropic.core.JsonMissing;

MessageCreateParams params = MessageCreateParams.builder()
    .maxTokens(1024L)
    .model(Model.CLAUDE_OPUS_5_6)
    .messages(JsonMissing.of())
    .build();
```